Launch Phenomenon and Investigation are the first two phases of the K–2 science lesson in Anthropic's `k12-lesson-plan-creation` skill. In the launch, the teacher shows or does the phenomenon directly without explaining it, asks "What do you notice? What do you wonder?", records students' observations and questions, and posts the lesson's driving question in simple language. The Investigation is hands-on: students observe, sort, measure or build, and they record through drawing and simple labels, not fill-in-the-blank worksheets.